A logistics company runs shipment-tracking agents on its own servers and wants to try the new release for a week, with the option of returning to 0.18.0 if dispatch problems appear. Its operations engineer asks what could close off that retreat.

One answer is dynamic workflows, which are on by default in self-hosted Claude Managed Agents 0.20.0. Once the first workflow run has happened, the only way to roll back is to restore a database backup, and every write made after that backup is lost. For this team, that could mean a week of data.

The server setting `workflows.enabled` prevents this. Set it to `false` in the new release's files before the maintenance window, and leave it there until the team is certain it will keep 0.20.0. On Kubernetes it belongs under `server.config` in the server values file, `cma-server-values.yaml`. On Docker Compose it goes in `compose.config.yaml`.